Protected health information (PHI) must stay out of Cowork on Claude Enterprise unless the HIPAA configuration has been applied to both Claude Code (local mode) and Cowork (local mode), even though Covered Models such as Claude Fable 5 work either way. Applying the configuration makes Cowork in the cloud unavailable, and Anthropic's Business Associate Agreement (BAA) doesn't cover the cloud version. The form of Cowork that qualifies as an Eligible Service under the BAA is Cowork in Claude Desktop with the configuration in place.